**Is there a special mode in Claude Duet for big jobs like a financial model? And does that eat more of my plan?**

You start a big job the same way as a small one, with a message. Describe what you need, and Claude Duet (research preview) works out which apps to use and how much effort the job takes. Bigger results come back as files that you can review and edit, such as a research brief, a financial model, a slide deck or a dashboard. Good candidates are tasks where you'd otherwise open several apps and assemble the answer yourself.

On usage, yes. Building a financial model or a deck requires more model turns and more background work, so it uses more of your plan's limits than a quick request does.